A marketer on a Max plan created an account with a new app by choosing the Claude login option. She then wondered whether her subscription had come along, so that the app's AI features would draw on what she already paid for.

It had not. Anthropic states that signing in with Claude is for account creation and login only and "doesn’t include Claude credits or usage from a Claude plan." Sign in with Claude, released in beta on December 16, 2026, lets users sign up for or sign in to supported plugins and apps with their Claude account, which spares them a separate login. The marketer gained an account and a way to log in. No credits and none of her Max plan's usage came with it.